**Blocked text that reappears in a reply or forward**

Words from a blocked email can still reach Claude when someone has replied to the message or forwarded it with the original quoted. Unless that later message has a listed sensitivity label of its own, Claude Desktop's local Microsoft 365 connector lets it through. Quoted email is one of the gaps in the connector's Microsoft Purview label list, which is configured under the field `sensitivityLabels`.